**Tracing older Opus versions behind one alias**

Camille maintains a robotics codebase and is labeling months of saved Claude Code sessions that all used the `opus` alias, the short name for the Opus model. She knows each session's Claude Code version and provider and needs the model.

| Version | `opus` resolved to |
| - | - |
| Before v2.1.154 | Opus 4.7 on Claude Platform on AWS; Opus 4.6 on Amazon Bedrock and Google Cloud's Agent Platform |
| v2.1.154 | Opus 4.8 on the Anthropic API |
| v2.1.207 | Opus 4.8 on Claude Platform on AWS, Amazon Bedrock, and Agent Platform |
| v2.1.219 | Opus 5 on all four providers |

Opus 4.8 thus reached the Anthropic API first and the other three providers in v2.1.207. Later releases moved the alias beyond Opus 5. To hold one version on a third-party provider, Camille can pin its ID with `ANTHROPIC_DEFAULT_OPUS_MODEL`.